**Workspaces as the boundary between workloads**

Separate workspaces keep Claude Managed Agents (beta) workloads with different trust levels apart. A budget cannot do this job, since it caps spending and does not limit what the agent does before the cap. Limit each workload to one workspace. Where you can, use a Workload Identity Federation rule enabled only in that workspace; otherwise use an API key scoped to it. A workload with access to several workspaces can act in any of them.